**Q: I'm building a timeline for our OAuth apps from Claude's compliance activity feed. Does one event type cover both the app and its client secrets?**

No, the feed at `GET /v1/compliance/activities` in the Claude Compliance API separates them. Three types follow the app itself:

- `platform_oauth_app_created`
- `platform_oauth_app_updated`
- `platform_oauth_app_revoked`

Two more follow its client secrets:

- `platform_oauth_app_client_secret_created`: a secret was created for the app, so the app can authenticate with it.
- `platform_oauth_app_client_secret_revoked`: a secret was revoked, so the app can no longer authenticate with it.

For a complete timeline, pass all five values in the `activity_types[]` filter. Revoking a secret and revoking the app are different events, so a filter on `platform_oauth_app_revoked` alone won't return secret revocations.